**I closed my laptop last night with a Claude Desktop SSH task going. I thought it would finish regardless, since it runs on the server, but it didn't. Why?**

Running remotely doesn't guarantee that a task finishes. While Claude Desktop is disconnected, a task can stop or wait. Two example causes:

* **Claude needs something from you.** It's waiting for an approval or for an answer to a question. Reducing permission prompts and questions makes Claude ask less often.
* **Claude Code's sign-in on the remote machine expired.** The task then either waits until Desktop reconnects or stops with `Claude Code on <host> stopped when its sign-in ended`.

To get it moving, open the session and select **Try again**, or send a message in the task's conversation.